**`jti_reused` failures in a service that fetches its own tokens**

*We request a JWT from our identity provider ourselves, cache it, and retry the Anthropic token exchange when something goes wrong. Now the Console history shows `jti_reused`. Where should we look?*

Start with the retry logic, since retry loops are the usual source of this failure. Workload Identity Federation exchanges your provider's JWT for a short-lived Claude API token, and by default a JWT carrying a `jti` claim can be exchanged only once. A loop that resends a cached JWT that was already exchanged fails with `jti_reused`.

The fix is to mint a fresh JWT for each exchange. Move the call to your identity provider inside the retry loop so that every attempt presents a new token and none reuses the cached one.